The Status section of `skill/templates/PLAN.md`, the "Single loop plan" template in Anthropic's single-agent-loop-kit repository, holds two checkboxes:

```markdown
- [ ] Verdicts agreed with the person (end of step 0)
- [ ] Main eval agreed and baseline measured (end of step 1)
```

These boxes set where work resumes. A new session begins at the first status box that is unticked, and after that it goes to the first unticked item in the worklist, the plan's ordered list of changes for moving a multi-agent system toward one agent loop.